A research organization deciding which Claude product to reach for when, and how to deploy Anthropic's beta life science application internally, will find both topics, along with customer examples and a rollout roadmap, in Anthropic's Claude Science product guide. One caveat applies to forward-looking content there: anything highlighted as on Anthropic's roadmap is subject to change and is not a commitment.